After a long refactoring session in Claude Code, a freelance game developer is left with several questions. The run felt slow, and he would like to see which requests went to the model, how many tokens were used, how long things took, and what path the agent followed through the job.

Those questions line up with what the Langfuse Observability plugin for Claude Code offers. According to its Claude marketplace listing, the plugin gives visibility into four things: model calls, token usage, latency and agent execution flow. Model calls cover his first question, token usage the second, latency (the time spent waiting) the third, and agent execution flow the last.

The listing says this visibility comes from instrumenting Claude Code sessions with OpenTelemetry-compatible tracing and sending the trace data to Langfuse. The plugin is listed at claude.com/marketplace/plugins/langfuse-observability.